`native_zoom_videosdk` is one of two core modules listed in the Video SDK Flutter module map, a reference file in the partner-built Zoom plugin of the anthropics/knowledge-work-plugins repository. The map assigns it session init, join and leave. Its companion in the core group is `native_zoom_videosdk_event_listener`, which holds the EventType constants. The Zoom plugin itself is a Claude plugin for planning, building and debugging Zoom integrations, and it keeps this map at `skills/video-sdk/flutter/references/module-map.md`.